An engineering manager's company has zero data retention (ZDR) for Claude Code. She wants a hiring budget by team and quarter as a working spreadsheet, and she assumes one of two things: either the arrangement blocks the feature entirely, or it extends to whatever she builds.

Both guesses are wrong. In organizations with ZDR for Claude Code, Claude Sheets, the beta spreadsheet built into Claude, is available in chat and Cowork. It isn't covered by zero data retention, and it isn't available in Claude Code.

She can ask in a chat, "Make a hiring budget by team and quarter," knowing that the sheet falls outside ZDR. Claude Sheets is offered on Pro, Max, Ultra, Team, and Enterprise plans. On Enterprise it stays off until it's turned on in Organization settings > Artifacts.